Staff at a chain of bike shops suddenly can't add anything from the company's plugin catalog. Dmitri had just uploaded a new zip of the inventory plugin and edited the catalog file on the web server.

This is a `url` plugin marketplace in Claude Desktop on 3P: a `marketplace.json` file and plugin archives hosted over HTTPS. An update goes out in this order:

1. Publish the new archive.
2. Update its `url` and `sha256` in `marketplace.json`.
3. If the marketplace is pinned, update `manifestSha256` and deploy the configuration.

Dmitri's marketplace is pinned, meaning `manifestSha256` fixes the version that devices get, and he skipped the third step. In Claude Desktop 19.39161.0 or later, users can't add plugins from the marketplace while their `manifestSha256` doesn't match the file.